**The same request through AWS**

Greg's company uses Claude through its AWS setup. He copied a Workspace creation command that targets `api.anthropic.com` with a bearer token, and needs the version for his environment.

On Claude Platform on AWS, Create Workspace uses a regional host and an AWS SigV4 signature:

```bash
curl https://aws-external-anthropic.$AWS_REGION.api.aws/v1/organizations/workspaces \
    -H 'Content-Type: application/json' \
    -H 'anthropic-version: 2026-10-21' \
    --aws-sigv4 "aws:amz:$AWS_REGION:aws-external-anthropic" \
    --user "$AWS_ACCESS_KEY_ID:$AWS_SECRET_ACCESS_KEY" \
    -H "x-amz-security-token: $AWS_SESSION_TOKEN" \
    -H "anthropic-workspace-id: $ANTHROPIC_AWS_WORKSPACE_ID" \
    -d '{
          "name": "Workspace Name",
          "display_color": "#6C5BB9",
          "tags": {"env": "prod", "team": "platform"}
        }'
```

The `--user` option carries the access key ID and secret, the `x-amz-security-token` header carries the session token, and `anthropic-workspace-id` is sent as a header too. If Greg later adds `external_key_id` for an AWS KMS key, the value on this platform is the key's ARN.